**Tried to start a Claude Code cloud session this morning and got "Your organization doesn't allow sessions in this environment." It worked last week. What happened?**

An Owner on your Team or Enterprise plan may have turned off personal environments, the Anthropic-hosted environments that belong to one person, such as your **Default** environment. The message "Environments are managed by your organization" can mean the same thing.

To get going again, select a shared or self-hosted environment for your new sessions, and do the same for your scheduled tasks and projects. If you start cloud sessions from the terminal, run this command in the Claude Code CLI and pick the environment there:

```
/remote-env
```

The command only sets your CLI default; it doesn't start a session.